**`~~email` in the HR plugin**

`~~email` is the placeholder for the user's connected email tool in the HR plugin of Anthropic's knowledge-work-plugins repository. Two MCP (Model Context Protocol) servers are included for this category: Gmail and Microsoft 365. The plugin's connector table lists no other options for email, making it the only one of the seven categories whose "Other options" column is empty.